**Surely `read:org_audit` only shows settings and metadata?**

*A teammate asked for a key with it. I figured that's harmless, since conversation content would need `read:compliance_user_data`.*

That assumption is wrong wherever the Compliance API is enabled. In that case, a Claude Enterprise Admin API key holding `read:org_audit` reads members' chats, files, projects, artifacts, and session transcripts. It doesn't need `read:compliance_user_data` for this, because the audit scope already includes every read endpoint of the Compliance API.

So the key your teammate wants would carry read access to member content as well as to member lists, plugins, and connectors. If the job only involves looking up members and invites, the narrower `read:members` scope does that.